**A colleague told me to use `pagingEachItem()` for Anthropic's org member list, but our PHP project has an older SDK release pinned. Does the version matter?**

It does: `->pagingEachItem()` needs version 0.55.0 or later of Anthropic's PHP SDK, so raise the pin if you are below that. The method auto-pages a list from the Admin API (the endpoints that manage your organization), meaning it fetches the following pages as you iterate. You would apply it to a call such as `$client->beta->organization->users->list(limit: 10)`.

Be careful about substituting `->getItems()` to avoid the upgrade. It yields the items of one page only, so any members on later pages are absent from what it returns.